The `tunnel-client` image of a Claude Enterprise MCP tunnel is rebuilt with a TLS-intercepting forward proxy's certificate authority (CA) under one condition: you chose "Inspect all connections". The install's certificate option makes no difference, so the rule is the same with a setup token and with your own certificates. Under "Exempt the tunnel client", leave this image as published, because trusting the CA lets the forward proxy read tokens.